**A user clicked "delete" in our app, but their agent session kicked off workflow runs that are still going. What are my options?**

You have two, and both finish the runs before you touch the Claude Managed Agents session. Either ask the agent to stop its runs, or wait until every run has ended. Call `sessions.delete()` or `sessions.archive()` only after that.

Don't use the session's status as a shortcut. It can read `idle` while a workflow run is open, and in that state a delete or an archive might come back with a 400. Switching to archive isn't a gentler path either, because an archive that goes through ends the open run. Once the runs are over, also confirm with `sessions.retrieve()` that `status` isn't `running`.